# Shortcuts to refuse in a Linked billing integration

Linked billing gives each linked customer an OAuth access token that bills only them. It is part of Claude Platform OAuth, a Beta Service. Each shortcut below looks harmless in review and breaks a rule of the feature.

**"Send the API key and the token together, to be safe."** With both on a Claude API request, the key takes precedence and authenticates it. The request then loses the one-customer limit. The Models endpoints differ, in that they can refuse a request that carries both.

**"Name the customer in a header and skip the billing policy."** If a request goes out with an API key, `anthropic-user-profile-id` alone leaves the charge with you, the app's developer. The result matches a request that has no header at all. The header has to travel with `bill_to: "user_profile"` in `billing_policy`, and with the `user-profiles-billing-2026-10-01` beta header.

**"Load the client assertion at startup."** The client assertion is the JWT that authenticates your app. Every refresh reads it from its file again.

**"Repeat the approved scopes in the refresh."** Leave the `scope` parameter out of refresh requests.

**"Release every hold once the suspension is over."** A connection ties a customer's Claude organization to one of your user profiles, and `on_hold` marks one whose refresh token might have been used. When a suspension ends, look at `hold_reason` first, and clear the hold only for `invalid_grant`. A hold with the reason `lost` stays, because resending that refresh token can end the customer's link. In TypeScript, Java and PHP, the fields are `onHold` and `holdReason`. In C# and Go, they are `OnHold` and `HoldReason`.